Orion by Gravity, listed in the Claude marketplace as an autonomous AI analyst, gives Claude four conversation tools. These are `ask_orion`, `create_conversation`, `list_conversations` and `get_conversation_history`. Among them, `ask_orion` is the one that carries the product's name, while the other three have "conversation" or "conversations" in their identifiers.